**A service account shows a workspace role nobody granted**

*I assumed a new service account had no workspace access until I gave it some. But listing its memberships shows `workspace_user` in the default workspace, and I never added that. Did someone else on my team do it?*

Nobody had to. Every service account in a Claude Console organization is an implicit `workspace_user` in the default workspace, and explicit roles you grant come on top of that. When you call `client.beta.organization.service_accounts.workspaces.list(service_account.id)` in the Python SDK (which needs the `org:admin` OAuth credential), that membership has its `implicit` flag set. After granting `workspace_developer` in a team workspace, the Claude Cookbook's example printed both:

```text
Default                      workspace_user         implicit
research-20260826-180659     workspace_developer    explicit
```

The first row is the automatic membership, and the second is the role that was granted.